A revenue operations specialist is preparing her company's Reply.io account for two new hires. Her checklist covers the email side, such as new mailboxes and how much they may send, and the plumbing that links outreach to calls and the CRM.

Reply.io MCP for Claude handles this kind of administration as well as campaigns. Once the plugin connects her Reply.io account to Claude, she can manage mailboxes, warm-up, signatures, sending limits and domain blacklists. That covers the email half of her list, including domains the company should not contact. For the other half, the plugin lets her set up automation triggers, tasks, call settings and CRM integrations. Tools such as `reply_connect_email_account_warmup` and `reply_add_blacklist_domains` appear among those the plugin lists. She works through the checklist in Claude, using the data her Reply account already has access to.